After an external key validation against a customer's KMS comes back with `status` set to `failure`, an administrator will want the message that goes with it. The Claude API's Validate External Key endpoint (beta organization API) supplies that message as a string in the response's `error` field. A successful validation has no message to report, so the same field is null then.